The QuickDesign CLI skill, whose default video model is Seedance 2.0 R2V (`seedance-2.0-r2v`), tells Claude never to start generating a spoken video unless the prompt contains quoted speech. According to the skill, a generic action prompt without quoted lines produces either silent video or model-babbled phonemes, and the credits are wasted. If the user did not supply a script, Claude drafts 4-12 seconds of dialogue that fits the brief, shows it in the plan summary that comes before generation, and then proceeds.